**How to dress a data pack tab to the datapack-builder standard**

These steps apply the presentation standards of datapack-builder, the skill in Anthropic's Investment Banking plugin that directs Claude in building investment committee-ready Excel workbooks.

1. **Pick one font.** Calibri or Arial 11pt is typical. Multiple fonts or font sizes are never allowed.
2. **Align the content.** Headers are bold and left-aligned, numbers are right-aligned, and sub-items take a 2-space indent.
3. **Format metric by metric.** Under Rule 5, a table that mixes kinds of data gives each metric its own format. In a segment analysis, revenue and revenue per store use $, while the store count stays a plain number.
4. **Mark the totals.** A single underline goes above subtotals and a double underline goes below final totals.
5. **Freeze panes** on the row and column headers.
6. **Limit borders** to places where the structure needs them. Boxing every cell is prohibited, as is excessive decoration. Charts are left out unless specifically requested.
7. **Decide on fill.** White or no fill is the default. When the user asks for colors or professional formatting, section headers get dark blue (RGB 68,114,196) with white text, sub-headers and column headers get light blue (RGB 217,225,242) with black text, input cells get light green/cream (RGB 226,239,218) with blue text, and calculated cells stay white with black text. Custom brand colors specified by the user can override this scheme.
8. **Read the result by the skill's rule:** "Font color tells you WHAT it is. Fill color tells you WHERE it is (if used)." Blue on light green should mark user-entered data, black on white a calculated value, and green on white a reference from another tab.